Channel setup through the Claude Tag API (beta, Claude Enterprise only) is done with the Set Up Slack Channel request, and it confirms four conditions before proceeding. If it returns `404`, check them in Slack:

- The channel is in the workspace.
- The channel isn't archived.
- Claude's Slack app can see the channel.
- The app is installed in the workspace.

For a workspace that your organization owns through an Enterprise Grid, the last condition changes: the app must be installed on the Grid.